**Can't I just start optimizing my Claude app against the eval I have, and add cases later if the results look murky?**

You can grow a set later, but that is the expensive order when you are hill-climbing, meaning running repeated rounds of changes to raise the score. You might pay for several rounds and then learn that the eval could never have seen the win. Do the comparison first. Compute the pass-rate noise floor, about `1/sqrt(n·reps)` for n cases run reps times each, and put it next to the improvement you would act on. For example, 25 cases × 2 reps gives about ±14 points, which is too coarse if a smaller gain would make you ship. Budget cases and reps together before the first round.